A freelance marketing consultant inherits a client's advertising account for garden tools. She suspects that part of the budget goes to items and shopper searches that don't pay off, and she also wants to learn which words buyers use when they shop.

Both jobs appear in the marketplace listing for Adspirer Retail Ads, a plugin that runs Amazon Ads and Walmart Connect retail media from Claude. The listing says the plugin can find products and search terms that are wasting ad spend, and that it can research shopper keywords. Search terms are what shoppers type into the retailer's search box.

The waste check covers two levels, so the consultant can look for waste among the advertised products and among the search terms. Keyword research addresses her second question. She would do this work from Claude, which reaches the ad platforms through Adspirer's hosted Retail Ads MCP (Model Context Protocol) server.